**Getting a Claude Managed Agent to open pull requests**

Suppose a hosted agent should fix a bug and submit the change for review. In Claude Managed Agents, that job takes two GitHub-related pieces. Code edits happen in a mounted copy of the repository, and `bash` pushes the resulting branch. Opening the pull request is a separate action that file access alone does not cover, because a `github_repository` mount only provides a filesystem. The agent config must therefore also declare the GitHub MCP server, whose tool for this last step is `create_pull_request`.